**There's a hand-edited `.env` in my background session's worktree. Claude Code's cleanup skips worktrees with stuff in them, so it's safe, yes?**

Not if `.env` is gitignored. Claude Code's periodic sweep, which removes subagent and background-session worktrees older than your `cleanupPeriodDays` setting, leaves a worktree in place while it still holds work. Work means changed files, untracked files or unpushed commits. Your gitignored files don't count toward that. A worktree whose only notable content is a gitignored `.env` therefore isn't kept on account of that file, and the sweep can remove it once it is old enough. Copy any gitignored files you need out of the worktree before that happens.